**Forum thread: "Added the profile ID to our Go service and nothing changed"**

**Question.** We ported our Claude API client from Python to Go and set each customer's user profile ID (the `uprof_` value that attributes a request to an end customer). Responses look identical with and without it. Did it work?

**Accepted answer.** Identical responses are expected, because the API doesn't return the ID. They also tell you nothing about whether it arrived: a path you missed or a proxy that drops headers would look the same.

Start with the option name, which varies by tool. Python uses `user_profile_id`, while Go and C# use `UserProfileID`. Java has `.userProfileId()`, PHP has `userProfileID`, and the `ant` CLI takes `--user-profile-id`. Each of them adds the `anthropic-user-profile-id` header.

Next, use the API's validation as a probe. With no ID, a request goes through unattributed. With a malformed or unrecognized ID, the Claude API rejects it with a `400`. Send one request twice along the same path:

| ID sent | Result | Meaning |
| --- | --- | --- |
| `not-a-profile`, then a real ID | `400`, then success | The API reads the ID on this path |
| `not-a-profile` | Success | The API doesn't read the ID on this path |

Repeat this for each code path.

**Reply.** Can't we just log the ID?

**Answer.** Logging lets you count customer requests sent without one, but it reflects what left your service and can't show what arrived. For an outside view, your Anthropic account team can tell you what share of your end-customer requests carry an ID.

One caution if you resell API access and so use `passthrough` profiles: a conversation that switches to or from a `passthrough` ID partway through can lose its earlier thinking blocks.